A developer studying how multi-agent systems divide their work notices that the summaries in Anthropic's research-agent demo, in the repository anthropics/claude-agent-sdk-demos, are meant to look polished, and he asks which agent is responsible for that. The last line of the `/summarize` slash command answers him: "Use the report-writer subagent for professional formatting."

A subagent is a specialized agent that the demo's Lead Agent delegates work to. The demo's README lists the Report Writer with the tools `Skill`, `Write`, `Glob`, `Read` and `Bash`, and describes its purpose as creating PDF reports with embedded visuals. Under `/summarize`, the formatting applies to two text files: the 1-page `files/reports/executive_summary_[timestamp].txt` and the full analysis in `files/reports/detailed_findings_[timestamp].txt`.